**Q: What is Claude supposed to do in is-this-a-problem when it doesn't know the answer?**

The skill tells Claude to say so, in these words: "I'm not sure, let me look properly". The is-this-a-problem skill, part of the product-legal plugin in Anthropic's claude-for-legal repository, exists to give product managers a fast verdict of ✅ Fine, ⚠️ Needs a look or 🛑 Hold. Uncertainty is one of the cases it lists for not using that quick triage. Its reasoning is that "a wrong fast answer is worse than a slow right one," so the instruction is to admit the doubt and take a proper look rather than produce a quick call.